"Set benchmarks for the progress that matters to you" is a section of AI Fluency for Scientists (beta) on Claude Academy. It notes that new models come out often and that their public scores say little about your own work. Learners build their own repeatable benchmark, which lets them tell in minutes whether a new model is better at their tasks. They also decide in advance what they will do when it is.